# Release chronicle: the Anthropic Go SDK from 22 to 30 September 2026

Four releases of the Anthropic Go SDK closed out September 2026.

**22 September, version 1.75.0.** This release added support for `claude-opus-5-5`, inline tool definitions and Model Context Protocol (MCP) tool-list pinning (beta).

**28 September, version 1.76.0.** A second model name, `claude-sonnet-5-5`, arrived along with a new thinking type called `between_tools`.

**30 September, version 1.77.0.** This release touched three areas.

For administrators, the Organization API endpoints became generally available. The Admin API grew to cover Plugins and Plugin Marketplaces, role-based access control (RBAC) groups and roles, spend limits, Claude Enterprise analytics, and usage and cost reports broken out per user. A plugin's org-wide installation setting could be removed from this version on.

For Managed Agents, the changes concerned what a session reports. Idle events could carry a refusal stop reason together with `stop_details`, and session errors gained repository error types.

For the MCP tunnels beta, `Tunnel` received a read-only `transport` object. The response to creating a tunnel began to include the one-time relay `token`.

**30 September, version 1.78.0.** Published on the same date as 1.77.0, it carried a single feature, the list spend limits endpoint. The shared date makes the two easy to confuse: spend limits entered the Admin API support in 1.77.0, but the endpoint for listing them was added in 1.78.0.